Some staff at a publishing house have switched on the option that brings Cowork's features into their ordinary claude.ai chat. The workspace administrator, Ines, wants to see how they use connected tools in that mode, and her Python parser must not break where the numbers are absent.

That option is Chat and Cowork unified. The beta Get Connector Usage endpoint (`GET /v1/organizations/analytics/connectors`, Claude Enterprise plan, `read:analytics` scope) reports connector use recorded while members had it turned on in the optional `chat_cowork_unified_metrics` field. It is split into `chat` for chat conversations and `sessions` for Cowork sessions. The field is omitted where Chat and Cowork unified is not available, and in date-range mode a count is null where it cannot be computed. For each `row` in `data`, Ines checks first:

```python
unified = row.get("chat_cowork_unified_metrics")
if unified:
    chat, sessions = unified["chat"], unified["sessions"]
```